An `Authorization` header set by a Claude Code marketplace entry reaches the archive server, while a `Cookie`, `Host`, or `X-Forwarded-*` header does not. The difference comes from a filter that removes names used for request routing or client identity and leaves authentication names in place. Claude Code applies it to each plugin entry in `marketplace.json`, the marketplace's catalog file, and it affects both the entry's `headers` field and the JSON printed by its `headersHelper` command.